Shared beta constants have their own home in Anthropic's official C# SDK for the Claude API. A developer searching for them should look one level above the beta message types, which live in `Anthropic.Models.Beta.Messages`. Dropping the final `.Messages` segment gives the namespace that contains the constants, `Anthropic.Models.Beta`:

```csharp
using Anthropic.Models.Beta;
```